**Forcing an immediate retry of a skipped plugin MCP server**

*Q: I fixed whatever was breaking my plugin's MCP server, but Claude Code is still skipping it with "recent failure cached". Can I retry now, both at the terminal and in my Agent SDK app?*

Yes, in both. Claude Code skips a plugin-provided stdio MCP server whose connection failed less than 15 minutes earlier, but you can request a new attempt without waiting.

- **Interactive Claude Code session:** run `/mcp`, select the server, then select **Reconnect**.
- **Agent SDK in TypeScript:** call `reconnectMcpServer()` with the server's name.
- **Agent SDK in Python:** call `ClaudeSDKClient.reconnect_mcp_server()` with the server's name.

Should the new attempt fail too, Claude Code reports that attempt's own error in place of the skip message.